The night before a festival ticketing site launches, an agent is fixing bugs and keeps nearing its spending ceiling. The developer wants to switch the ceiling off for tonight and put it back tomorrow.

Only the first half of that plan works. In Claude Managed Agents (beta `managed-agents-2026-04-01`), the ceiling is a session budget, and posting `{"budget": null}` to the session removes it entirely. The cURL request is:

```bash
curl -X POST https://api.anthropic.com/v1/sessions/$SESSION_ID \
  -H "Content-Type: application/json" \
  -H "x-api-key: $ANTHROPIC_API_KEY" \
  -H "anthropic-version: 2026-10-21" \
  -H "anthropic-beta: managed-agents-2026-04-01" \
  -d '{ "budget": null }'
```

Removal is one-way, and a removed budget can never be re-added to that session. Because she wants a limit again tomorrow, raising the cap at the same endpoint suits her better. The session keeps its budget, which she can lower later to any figure above the list cost consumed.